**Could someone post an end-to-end example where Claude calls my Python function automatically? Fragments aren't clicking for me.**

The Anthropic Python SDK does it in three steps: decorate the function with `@beta_tool`, hand it to `client.beta.messages.tool_runner`, and loop over the runner.

```python
import json
from anthropic import Anthropic, beta_tool

client = Anthropic()


@beta_tool
def get_weather(location: str) -> str:
    """Get the weather for a given location.

    Args:
        location: The city and state, for example, San Francisco, CA
    """
    return json.dumps({"location": location, "condition": "Sunny"})


runner = client.beta.messages.tool_runner(
    max_tokens=1024,
    model="claude-opus-5-6",
    tools=[get_weather],
    messages=[{"role": "user", "content": "What is the weather in SF?"}],
)
for message in runner:
    print(message)
```

The decorator builds the tool schema from the signature and docstring. The runner, which lives in the SDK's `beta` namespace, sends one API request per iteration. If a response calls `get_weather`, the runner executes it and returns the result to the model in the next iteration.